A portfolio manager wants an estimate of a listed company's intrinsic value before an afternoon call. He has no growth forecast of his own and asks what he needs to supply at the least.

For the dcf-model skill in Anthropic's anthropics/financial-services repository, which builds discounted cash flow valuations in Excel, the minimum is two things. The first is a company identifier, which can be a ticker symbol or the company's name. The second is growth assumptions, meaning revenue growth rates for the projection period.

His missing forecast is not a blocker, because the skill accepts "use consensus" in place of explicit revenue growth rates. He can give the ticker and write "use consensus". Everything else is optional, including the projection period, which defaults to 5 years, and the terminal growth rate, which defaults to 2.5-3.0%.